Priya has just started contributing to the claude-agent-sdk-python repository, the home of the Claude Agent SDK for Python. After fixing a typo in an example, she wonders whether the project already has a ready-made shortcut for recording her change, so that she doesn't have to describe the job to Claude Code from scratch.

It does. The repository includes a Claude Code custom slash command, a reusable instruction kept as a Markdown file, at `.claude/commands/commit.md`. The file opens with frontmatter, a short block of settings between two `---` lines, and one of those settings states the command's purpose:

```
description: Create a git commit
```

To confirm what the command is for, Priya can open `.claude/commands/commit.md` and read that line. The description, "Create a git commit", matches the job she wants done.